The Description-Discernment loop taught in Claude Academy's AI Fluency for Small Businesses course is iterative. Description is telling the model what is wanted, and Discernment is judging what it sends back. The two repeat in turn, and whatever the user learns from each AI response should be used to refine the prompt that follows it.